**Q: I heard MCP has decided to add annotations that change from call to call, plus annotations on tool responses. When did that get approved?**

Neither was approved as of the MCP Tool Annotations Interest Group charter dated 2026-04-20. That charter treats both as ideas to explore. The group considers whether three kinds of extension are worth adding to the Model Context Protocol: runtime annotations, meaning annotations that change between invocations; tool response annotations; and structural changes to the annotation system. Runtime annotations and tool response annotations both appear among the charter's open questions. A favorable view from the Interest Group would still be only a recommendation, since MCP specification changes are made through the SEP proposal process.